**How the PD-L1 control sequences are assembled**

Only public sequences appear in the reference panel for the binder-gauntlet PD-L1 sample in anthropics/life-sciences. Building the panel takes two steps. First the fetch script downloads the entries from the Protein Data Bank and UniProt. Then Claude, as part of the binder-gauntlet workflow, cuts the control sequences out of those entries and records the chain and residue range for every record. The resulting file is `controls/panel.fasta`.